**Switch to admin view** is a footer link in the Account portal, the part of the Claude for Government web portal where people view their own details. It appears for organization owners and tenant administrators. Selecting it takes them out of their personal account pages and back to the administrative area. It sits in the same footer as the user's email address and the **Sign out** button.